**A Bash command at 14:00 UTC**

Claude successfully runs a Bash command in a chat at 14:00 UTC, its first successful command, file creation, or file edit there that day. Counting begins at that moment and stops at the end of the UTC day. That span is one session under the rule that the Claude Enterprise Analytics API introduced on November 20, 2026 for Chat and Cowork unified. Because rollout was gradual, an existing chat could switch later than a new one, and nothing in the API indicated whether a chat had switched.